A patent-search tool sells each prior-art investigation at a flat fee. To protect the margin, its developer wrote a watchdog script that tallies costs and tries to kill runs that get expensive.

Claude Managed Agents (beta header `managed-agents-2026-04-01`) offers a built-in ceiling. The optional `budget` field on CreateSession is a hard dollar cap on what a session, one run of an agent, spends at list prices:

```json
{
  "agent": "agent_abc123",
  "environment_id": "env_abc123",
  "budget": {
    "type": "limit",
    "max_list_cost": { "amount": "2500", "currency": "USD" }
  }
}
```

Here `"2500"` is an integer string in cents, which makes the cap $25.00. `USD` is the only accepted currency.

Timing matters: the budget must be in the creation request. A later session update can change or remove it, but a session created without one cannot gain one.